The `tax-prep` skill in Anthropic's small-business plugin describes its named connectors as "the tested paths, not a wall." If a business owner wants the flow to use a tool that isn't connected or listed, Claude offers `build-connector`. That option checks the connector directory first and connects through Zapier otherwise, never hand-building against a raw API. After the connection exists, the tool joins the skill like any other optional connector, under the same approval gates.